Land surveyors finish a job by exporting a map from a desktop drafting program, renaming the output files and updating a plain-text job log. A developer automating this routine has Claude open a terminal window on screen and type commands into it keystroke by keystroke.

The computer use toolset, `computer_toolset_20260801`, doesn't have to stand alone. Other tools can be declared next to it in the same `tools` array of a Messages API request. With a model such as `claude-opus-5-6`, Claude typically uses the text editor tool and the bash tool alongside computer use. In the Python SDK, the argument looks like this:

```python
tools=[
    {"type": "computer_toolset_20260801"},
    {"type": "text_editor_20250728", "name": "str_replace_based_edit_tool"},
    {"type": "bash_20250124", "name": "bash"},
],
```

The toolset entry carries only a `type`, while the two companion tools each carry a `type` and a `name`. Adding them is optional.